Priya runs a small footwear shop and has three pictures: a creator's selfie, a side shot of a sneaker and a top shot of it. She wants the shoe in the creator's hand without the selfie turning into a glossy new image, and she wonders whether three pictures call for a different kind of prompt.

The QuickDesign skill, in the anthropics/claude-plugins-community repository, covers this in `avatar-edit-not-regenerate.md`. For UGC images, meaning ones that should pass as a real creator's post, it tells Claude to keep an edit-style verb for `nano-banana-2` even with several references. Edit-style asks the model to modify the selfie, while compose-style asks for a fresh frame. The product photos remain pixel anchors through `@Image2` and `@Image3`; only the opening verb changes:

```
Edit @Image1: add a beige low-top sneaker matching @Image2 / @Image3 exactly
in her right hand, held at chest level with the side profile facing the lens.
```